**Q: What order do the messages go in on the second call, the one after I've run the tool? And do I drop the tool definitions by then?**

Send the full history to the Claude API in three messages: the original user message, the assistant's previous response (which contains the `tool_use` block), and a user message with the `tool_result` block. Anthropic's Python example keeps the definitions, passing the same `tools` and `tool_choice` as in the first request:

```python
followup = client.messages.create(
    model="claude-opus-5-6",
    max_tokens=1024,
    tools=tools,
    tool_choice={"type": "auto", "disable_parallel_tool_use": True},
    messages=[
        {"role": "user", "content": user_text},
        {"role": "assistant", "content": response.content},
        {"role": "user", "content": [
            {"type": "tool_result", "tool_use_id": tool_use.id, "content": json.dumps(result)}
        ]},
    ],
)
```

`user_text` is the first request's message, `response` is that request's reply, and `result` is your tool's output.